Strengthening workers, supporting human connection, expanding worker voice, and improving the quality of work are the four uses of technology in a definition given by Alistair Stephenson of the National Domestic Workers Alliance. The approach sets aside the question of what can be automated. It begins by asking whose life and work the technology can improve and who gets to decide. The alliance, which built the Ask Aya tool, coined a name for this: dignity-driven AI.